**Marking origin without stamping the artwork**

A museum kiosk builder has Claude render timeline graphics and short audio cues. The curators want each item to carry its origin, and the developer has started overlaying a visible corner stamp that the designers dislike.

On the Claude API, supported image, video, and audio files that Claude produces in the code execution tool's sandbox already carry C2PA Content Credentials when downloaded through the Files API. A Content Credential is a cryptographically signed manifest embedded in the file's metadata, and the visible content stays unchanged.

There is nothing to enable: requests and response handling remain as they are. The ordinary Python SDK download is enough:

```python
file_metadata = client.files.retrieve_metadata(file_id)
file_content = client.files.download(file_id)
file_content.write_to_file(file_metadata.filename)
```

Text files, PDFs, and office documents aren't signed, and re-encoding or format conversion removes the credential.